Anthropic's triage-nda skill (legal plugin, knowledge-work-plugins repository) rates a non-disclosure agreement RED, for significant issues, when any one of its triggers appears. Among them: the NDA is unilateral when mutual is required, or runs in the wrong direction for the relationship; critical carveouts are missing, especially independent development or legal compulsion; non-solicitation or non-compete provisions are embedded; exclusivity or standstill provisions lack appropriate business context; or the term is unreasonable, meaning 10+ years, or perpetual without trade secret justification.